A search result for a vendor-published MCP server counts only when it meets one of two conditions: it is hosted on the vendor's own domain, or the vendor's own documentation links to it. For an accepted result, the plant is shown the vendor's name, the URL, the documentation page behind the finding, and any beta, preview or labs label in the vendor's exact wording. The Claude for Manufacturing plugin gives Claude this test for systems missing from its registry, in the Connector options step of the `onboarding` skill.